Take ten entries from a Compliance API Security posture response: six with `rating` `passed`, two `failed`, and two `not_attested`, one of which has `status` `attestation_not_enabled`. The passed number is six. The total is nine, because it adds the `passed`, `failed` and `not_attested` entries but drops any `attestation_not_enabled` one. A client must do this arithmetic itself, as the response carries no score and no counts, overall or by group. The method follows the summary line of the Security posture page.